`ZoomVideoSDKRawDataMemoryModeHeap` is the heap memory mode for raw data in the Zoom Video SDK. The Zoom plugin's Linux guide marks memory management as critical, because YUV frames can be large, and says always to use heap mode. It is set on the initialization parameters, once for video raw data and once for share raw data:

```cpp
// Initialize with heap mode
init_params.videoRawDataMemoryMode = ZoomVideoSDKRawDataMemoryModeHeap;
init_params.shareRawDataMemoryMode = ZoomVideoSDKRawDataMemoryModeHeap;
```